A backend block is absent from the Terraform file for customer-owned storage on Amazon S3 in Enterprise Frontier Safeguards (beta), so Terraform stores its state in the folder where you ran the file. Keep that entire folder, including these items:

```text
terraform.tfstate
.terraform/
.terraform.lock.hcl
```

Without the state, the next apply fails at the bucket. It keeps failing until you restore the state or run `terraform import` for the resources.